To separate Anthropic's pre-built Skills from a workspace's custom ones in a listing, filter by origin in the request itself. The Claude API serves both kinds of Agent Skills, its folders of instructions, scripts, and resources, from the same endpoint, so either kind can show up in the response. The endpoint is List Skills, and the parameter that does the filtering is named `source`.